A help desk technician gets a ticket from an employee who belongs to two teams but receives only one team's tools in the Claude add-in for Office. A second ticket asks what a new hire who is in no listed group will receive.

Their company uses the Python reference bootstrap server for Claude in Office, from Anthropic's `anthropics/financial-services` repository. Both answers are in `RULES`, the table in `config.py` that decides which skills and MCP servers each employee gets.

The first matching rule wins, so order matters. An employee who fits two rules gets the result of whichever comes first, and moving a rule higher changes the outcome for such people. The rule at the bottom has an empty condition, `when: {}`, and serves as the default. The new hire, who matches nothing above it, gets what that last rule assigns.